To keep requests small, a recipe-coaching app rewrites older chat turns into one-line summaries before each call to the Claude Messages API. It also sends back the `thinking` blocks from earlier responses. The developer wonders whether the two habits can coexist.

They conflict. Under preserved thinking, a `thinking` block stays valid only as long as everything ahead of it is left alone: the `system` prompt, the `tools` definitions, and the earlier messages. Rewriting an old turn into a summary changes the messages that come before later `thinking` blocks, and that invalidates those blocks. A reworded system prompt or an altered tool list has the same effect.

The `claude-api` skill, an open-source Agent Skill bundled with Claude Code, can locate and repair such edits. From the app's repository, run:

```text
/claude-api preserved-thinking-migration
```